Cloning his lab's repository by hand always works for Felix, a research software engineer: git asks for a credential and he types it. When Claude Code tries to fetch the same HTTPS address as a plugin catalog, it fails without asking anything.

```text
/plugin marketplace add https://gitlab.example.com/your-group/your-marketplace.git
```

Claude Code turns off git's prompts and askpass programs when it clones a private marketplace over HTTPS, and that includes a program set in `GIT_ASKPASS`. If git would have to ask for a credential, the clone fails rather than prompting.

Git credential helpers do apply. Felix can store his access in one of them and then add the marketplace again. Access set up with `gh auth login`, the macOS Keychain, or `git-credential-store` works.